Keeping your own user records in step with stored credentials is easier when the platform tells you about changes. Claude Managed Agents, in beta under the `managed-agents-2026-04-01` header, offers webhook subscriptions for this purpose. For a credential that is archived, deleted or fails to refresh, listen for `vault_credential.archived`, `vault_credential.deleted` and `vault_credential.refresh_failed`. For the vault that groups an end user's credentials, listen for `vault.archived` and `vault.deleted`. These names do not make up the complete list of webhooks.